An inventory that groups API keys by workspace through Anthropic's Admin API has to handle two kinds of key on Claude API version `2026-10-21`. Keys tied to a workspace, including the default workspace, carry that workspace's ID, while keys scoped to the whole organization lack the field altogether. The field in question is `scope.workspace_id`, which took over from `workspace_id` when that version stopped returning the older name.